**Clients started uploading Word files to our Claude summarizer**

*We built intake around the PDF extraction from Anthropic's legal summarization example, and now .docx contracts are failing before they ever reach Claude. Did we misconfigure the model?*

The gap is in your data extraction step, ahead of the API call. That example demonstrates pulling text out of PDFs, using `pypdf` in its Python version, and then passes the cleaned text to Claude in the prompt. It shows one format only.

Real-world legal documents might come as PDFs, Word documents, text files or other formats. List the file types you expect to receive, and make sure the pipeline can convert each of them to text. Once a Word contract has been converted, its text can go into the same summarization prompt that you use for PDFs.